# The Computer Toolset in the Anthropic Python SDK

`computer_toolset_20260801` occupies one entry in a request's `tools[]` array, yet it gives the model a whole family of desktop tools such as `screenshot`, `left_click` and `type`. The Anthropic Python SDK's identifiers call these individual tools *members*. The toolset is used through the SDK's beta interfaces.

No desktop driver comes with the SDK. You write one by subclassing `BetaAbstractComputerToolset20260801` from `anthropic.tools.computer` and connecting it to whatever reaches your desktop, for instance a VNC client, a remote-desktop API or xdotool.

Each tool is a method with the parameters `(self, context, input)`, where `context` is a `BetaToolsetCallContext`:

```py
from anthropic.tools.computer import BetaAbstractComputerToolset20260801, BetaScreenshotResult, BetaToolsetCallContext
from anthropic.types.beta import BetaComputerScreenshotInput

class MyDesktop(BetaAbstractComputerToolset20260801):
    def __init__(self, backend, **options):
        super().__init__(**options)
        self.backend = backend

    def screenshot(self, context: BetaToolsetCallContext, input: BetaComputerScreenshotInput) -> BetaScreenshotResult:
        return BetaScreenshotResult(data=self.backend.png_base64())
```

The `input` argument arrives already parsed, as the `BetaComputer<Tool>Input` type from `anthropic.types.beta` that matches the tool. The docstring of that type is the tool's contract.

Seventeen tools can be overridden:

- Keyboard: `key`, `hold_key`, `type`
- Pointer: `cursor_position`, `mouse_move`, `left_mouse_down`, `left_mouse_up`, `scroll`
- Clicks and drags: `left_click`, `left_click_drag`, `right_click`, `middle_click`, `double_click`, `triple_click`
- Viewing and timing: `screenshot`, `zoom`, `wait`

A driver implements only the tools its backend supports. Any tool left without an override is sent to the API as `enabled: false`, so the class above enables `screenshot` alone.

Applications built on `AsyncAnthropic` use a different base class, `BetaAsyncAbstractComputerToolset20260801`. Its tools and its `close` method are `async def`.